Is the request stuck when some time passes without a new count of Claude's reasoning tokens? A quiet period like that doesn't show a stall. The Claude API sends its streamed estimates at irregular intervals, so a progress display built on them advances unevenly. Logic that cancels a stream because no fresh estimate has come would be acting on an unreliable signal. The estimates in question are the `estimated_tokens` values on `thinking_delta` events, a beta feature requested with the `thinking-token-count-2026-05-13` header.